**Missing end events after removing a session**

A client that watches the event stream for a workflow run to finish won't see the ending if the session is archived or deleted first. In the Claude Managed Agents beta, the remedy depends on which request succeeded. Following a delete, there is nothing to look for, since no `workflow_run` event marks the runs' end. Following an archive, the open runs have ended with `{"type": "stopped"}`, and the records are readable by listing the session's events. The ones to look for are `workflow_run.status_ended` and, for any phase left open, `workflow_run.phase_ended`.